**What happens when a plugin scan has no Anthropic credentials**

With no static key and no federation rule ID, the Claude-based review of marketplace entries is skipped gracefully, as a no-op. That lets a team add the workflow everywhere and roll out auth incrementally. Turning the review on takes exactly one of two methods: `anthropic-api-key` (for example `${{ secrets.ANTHROPIC_API_KEY }}`), or the Workload Identity Federation inputs starting with `anthropic-federation-rule-id`. This behavior belongs to the `scan-plugins` GitHub Action in the anthropics/claude-plugins-community repository.